**Untouched agent, new `session.error`**

*Nobody has edited this agent since we created it, and its web tool settings passed back then. Today a Claude Managed Agents session errored on them and stopped. How?*

Passing at create time is not a permanent approval. Each session validates the configuration again when it first initializes `web_search` or `web_fetch`. If a setting that was accepted earlier is no longer valid, the session emits a `session.error` event and its status becomes `idle`. It does not retry, so waiting changes nothing.

Have your client handle `session.error` for agents with web tools, including long-standing ones. To recover, correct the setting through a session tools update, update the agent so that new sessions get the fix, and send a new `user.message`.